A retailer has opened a new branch, and the tills there cannot reach the head-office servers. The engineer tracing the fault suspects a missing path through the Palo Alto Networks firewall. She wants to inspect the network side first and then correct a route if one is wrong.

PanOS MCP, the Claude marketplace plugin for controlling PA-Series firewalls and Panorama with AI, lists tools for both steps. For inspection, the listing includes get_interfaces, get_zones, get_routing_table, get_arp_table, get_vlans, get_dhcp_leases and get_dns_proxy. For static routes, which are fixed paths configured by hand, it names three tools: get_static_routes, add_static_route and delete_static_route.

Going by those names, get_routing_table and get_static_routes suit the search for the missing path. If a route is absent, add_static_route is the matching tool, and delete_static_route is the one for a route that should not be there.